Hiro is opening a food truck and plans to announce it on two social networks and in a newsletter. He wants to know what size each image should be. The canva-creator skill in Anthropic's small-business plugin includes format guidance by channel for Canva exports, and the file type is `png` in every case.

The dimensions differ by channel. An Instagram feed post is square, at 1080×1080. An Instagram story or Reels cover is 1080×1920. A Facebook feed image is 1200×630, and an email header is 600×200.

For Hiro's launch, covering all four placements means four different sizes. Each design is exported through `POST /exports` with `"type": "png"` in its `format` object.